`DISABLE_TELEMETRY` and `DO_NOT_TRACK` affect access to Remote Control in Claude Code once a Team or Enterprise organization requires trusted devices. From that point, a member who has either one set needs to unset it in order to use Remote Control, the feature for viewing or steering local sessions remotely. This condition accompanies Trusted Devices, the beta device-verification feature that Anthropic announced on June 25, 2026.